Dev manages a fleet of laptops at a design agency, many of them on old builds of Claude Desktop on third-party inference (3P) with Amazon Bedrock. He also installs Claude Code by hand on several servers that developers reach over SSH. He is planning next quarter's patching and wants to know what is urgent and in what order.

The deadline comes from Auto mode, in which a safety check reviews Claude's actions. Claude Code's built-in safety check ends on February 16, 2027, and after that, turns in Auto mode can fail on Claude Desktop versions earlier than 19.9903.1. Before the date, Dev should bring every device to 19.9903.1 or later. Because he installs Claude Code on the SSH hosts himself, those hosts come first in his schedule, ahead of the laptops.